**Q: Our agents run on AWS. Can the `ant` command-line tool work with Claude Managed Agents on Amazon Bedrock, and can I attach to a session there?**

Yes to both. Version 2.15.0 of the Anthropic CLI (`ant`), released on 2026-12-01, added support for Claude Managed Agents on Amazon Bedrock. That release also added a beta command, `ant beta:bedrock:sessions connect`, which attaches to a session on Amazon Bedrock.

If you have used `ant beta:sessions connect`, there is nothing new to learn, because the Bedrock command shipped with the same flags and views. One requirement came with it: the `beta:bedrock:*` commands need a Bedrock region, given with `--bedrock-region` or the `ANTHROPIC_BEDROCK_REGION` environment variable.